Browser localStorage is where the Claude Office add-ins for Excel, PowerPoint, Word and Outlook keep the credentials for an organization's LLM gateway, the service that routes requests to a chosen provider. The add-in runs in a sandboxed iframe, and the localStorage it uses belongs to that iframe. Claude Code handles the same job differently: its gateway credentials sit in the OS keychain or in environment variables. An IT team that already runs Claude Code through a gateway will meet this difference when it deploys the add-ins.